A release check for a ski-resort concierge app compares a Claude agent's name with the expected text, and the comparison fails even though both look right. The captured value still carries its JSON quote marks, and the developer has started stripping them with `sed`.

Two global flags of the Anthropic CLI (`ant`) do this together. `--transform` applies a GJSON path, a short expression that selects part of a JSON document, to the response. `-r`, also spelled `--raw-output`, prints the transformed result without quotes when that result is a string, following jq's semantics.

```sh
NAME=$(ant beta:agents retrieve --agent-id agent_01... --transform name -r)
[ "$NAME" = "Resort Concierge" ] && echo ok
```

Agents are a beta resource, which explains the `beta:` prefix. With the pair of flags in place, `NAME` holds the bare string and the `sed` step can be deleted.